The team behind a travel-itinerary assistant built on Claude is sketching ways for several models to share each request, hoping some arrangement will score as well for less money. They plan to spend a week testing the arrangements against their eval.

The measured record points to a simpler candidate. In eval-driven cost searches on representative benchmark evals, one strong model at the right effort level beat every team shape, across every measured comparison, on the cost-score plane (cost plotted against eval score). Effort is the Claude API setting that can be turned down on a single model to look for a cheaper passing configuration.

The week is better spent walking model and effort combinations for one model, tuning the prompt once the model is frozen, and confirming the result. The benchmark finding predicts the shape of the outcome; the team should still re-measure on its own eval.